Pausing has a narrow effect on a scheduled deployment in Claude Managed Agents (beta): from that moment, the cron schedule stops triggering new runs. Sessions that earlier deployment runs already started are left alone and continue their work. The `run` endpoint also stays available, so a manual run still goes through while the deployment is paused. In Python:

```python
client.beta.deployments.pause(deployment.id)
run = client.beta.deployments.run(deployment.id)  # still allowed
```